**Claude LTI (Canvas integration)**

The Claude LTI is an LTI 1.3 integration that connects Claude for Education to Canvas, the Learning Management System (LMS) made by Instructure. Enabling it is administrator work. The setup steps are written for two groups: Claude for Education administrators and LMS administrators. Some of the steps take place in the Canvas admin area, and the rest take place in Claude for Education organization settings.